**`sandbox_egress_restricted` on Update Service Account (Claude API, beta)**

`sandbox_egress_restricted` is an error code that the Update Service Account endpoint, `POST /v1/organizations/service_accounts/{service_account_id}`, can return, and it comes with HTTP status 403. The code is found in the response body as the value of `error.details.error_code`. Like any method of the Claude API, this endpoint for editing service accounts (named non-human identities in an organization) can also return the general HTTP errors.